A tabletop gaming site uses Claude to write adventure handouts. Each handout should look familiar, with a title, a scene description and notes for the game master, but the sections vary in number and mix prose with lists. The developer tried describing handouts as a fixed set of JSON fields and found that many adventures did not fit.

On Claude Platform, structured outputs is the recommended feature for JSON that follows a schema. The exception is when a developer needs more flexibility than a schema allows, and the handouts are such a case. Prompting techniques for consistency are then the better choice.

The developer can define the layout precisely in the prompt with a custom template:

```text
Structure the handout like this:
Title: ...
Scene: one or more paragraphs
Game master notes: prose or bullet points
```

Adding a sample handout helps too, because examples are more effective than abstract instructions.